Code with Claude is a series of developer events hosted by Anthropic. Each event runs for a day and combines three kinds of activity: hands-on workshops, live demos of new capabilities, and conversations with the teams behind Claude. Anthropic scheduled the series in San Francisco, London and Tokyo, with both in-person seats and a livestream.